`anthropic.NewUserMessage` is the Anthropic Go SDK helper that turns a text block into a user turn for the `[]anthropic.MessageParam` slice. The block it wraps comes from a second helper, `anthropic.NewTextBlock("...")`. On the response side, the Claude API quickstart ranges over `message.Content`, asserts each `block.AsAny()` value to `anthropic.TextBlock`, and prints the `Text` field when the assertion succeeds.

```go
Messages: []anthropic.MessageParam{
	anthropic.NewUserMessage(anthropic.NewTextBlock("List three uses for baking soda.")),
},
```

```go
for _, block := range message.Content {
	if textBlock, ok := block.AsAny().(anthropic.TextBlock); ok {
		fmt.Println(textBlock.Text)
	}
}
```